**How to build and run an image-to-Pydantic program with `AnthropicMultiModal` (LlamaIndex, Python)**

These steps follow the Claude Cookbook's LlamaIndex multi-modal notebook of March 8, 2024. They assume that `llama-index` and `llama-index-multi-modal-llms-anthropic` are installed and that `ANTHROPIC_API_KEY` is set.

1. Define the Pydantic classes that describe the answer, load the image, and write the prompt.

```python
from pydantic import BaseModel
from llama_index.core import SimpleDirectoryReader
from llama_index.core.program import MultiModalLLMCompletionProgram
from llama_index.multi_modal_llms.anthropic import AnthropicMultiModal

class TickerInfo(BaseModel):
    """List of ticker info."""
    direction: str
    ticker: str
    company: str
    shares_traded: int
    percent_of_total_etf: float

class TickerList(BaseModel):
    """List of stock tickers."""
    fund: str
    tickers: list[TickerInfo]

image_documents = SimpleDirectoryReader(input_files=["ark_email_sample.png"]).load_data()

prompt_template_str = """\
Can you get the stock information in the image \
and return the answer? Pick just one fund.
Make sure the answer is a JSON format corresponding to a Pydantic schema. The Pydantic schema is given below.
"""
```

2. Create the LLM and the program. Both the images and the prompt go into `from_defaults` at this point.

```python
anthropic_mm_llm = AnthropicMultiModal(max_tokens=300)
llm_program = MultiModalLLMCompletionProgram.from_defaults(
    output_cls=TickerList,
    image_documents=image_documents,
    prompt_template_str=prompt_template_str,
    multi_modal_llm=anthropic_mm_llm,
    verbose=True,
)
```

3. Call the program with empty parentheses, since it already holds its inputs.

```python
response = llm_program()
print(response)
```

Two pieces of output appeared in the notebook's run. During the call, the program built with `verbose=True` printed the model's unparsed JSON answer after the prefix `> Raw output:`. The `print(response)` line then showed the return value, which was a parsed Pydantic object and not a JSON string:

```
fund='ARKK' tickers=[TickerInfo(direction='Buy', ticker='TSLA', company='TESLA INC', shares_traded=93664, percent_of_total_etf=0.2453)]
```